**Mistakes that the project tags API rejects without naming a code**

Several faults in a project tags call (beta) to the Claude Admin API produce an error with nothing in `error.details.error_code`. Too many tag keys in one request, too many tags on one project, a badly formed body or query parameter, and an ID without its expected prefix (for example, one taken from a classic project's URL) all yield `400`. Using an Admin API key whose scope doesn't cover the operation yields `403`.